**Q: I maintain an open-source wrapper around the Claude API, and users can supply their own endpoint URL. Should my tools turn on eager streaming for everyone?**

Not when a custom `base_url` is set. `eager_input_streaming: true` on a tool makes its input fragments stream as they're generated rather than after buffering, but a proxy or gateway between the client and the API may reject the field. You can't tell from your library what a user's URL points at.

A sound policy is to leave the field off whenever `base_url` is customized, and to offer an explicit opt-in for users who confirm that the upstream is the real API. With the field off, the API buffers and validates each tool-input parameter before emitting any `input_json_delta` for it, so large parameters arrive after a silent gap.